Claude Desktop for Linux gives Claude an app of its own on Ubuntu and Debian. Anthropic presented the beta, announced June 30, 2026, as a way to work with Claude in that dedicated app instead of in a browser tab or the terminal. Inside it, a Linux user finds chat, Claude Cowork, and Claude Code.